Claude Code usage analytics exist on both Claude Console and Claude Enterprise, and both report lines of code written, acceptance rate and daily active users. Spend is shown differently: Console reports daily spend, while Enterprise reports month-to-date spend per member in Organization settings under Usage. Contribution metrics also differ. Console provides them via the Claude Code Analytics API, and Enterprise shows PRs created and lines of code committed with Claude Code assistance.